**How do I limit a Claude Tag allow entry to one folder of a site, without catching look-alike URLs?**

Anchor the pattern with `^`. Path patterns in a Bundle's domain entries (Claude Tag API, beta, Claude Enterprise organizations only) are RE2 regular expressions that can match at any position in the path. Unanchored, `/docs` matches `/docs`, but also `/docs-old` and `/private/docs/plan`. The anchored `^/docs/` matches only paths under `/docs/`, and it leaves out `/docs` itself. This Python SDK call sets the anchored pattern on an existing entry, replacing the stored list:

```python
client = anthropic.Anthropic()

domain = client.beta.organization.claude_tag.bundles.domains.update(
    "apr_01Tk7mWb4XcQ9dF2yLs8Vn3e",
    bundle_id="capp_011CZkZjLP1cWxj5EtMmdgbq",
    match={"path_patterns": ["^/docs/"]},
)
```